**Do sessions fail while the worker is being restarted?**

The maintainer of a podcast-transcript cleanup tool reboots the worker box for updates now and then. Worried that jobs submitted during the reboot would error out, he began writing a loop that checks whether the machine is up before creating anything.

Claude Managed Agents (beta) handles this case for self-hosted sandboxes. A session that targets a self-hosted environment is placed in that environment's queue and waits there until a worker claims it. When no worker is connected, the session remains queued instead of failing.

So he can create the session while the box is down, and it waits for a worker. If a session seems stuck, he can check for connected workers with the Python SDK:

```python
client = anthropic.Anthropic()

stats = client.beta.environments.work.stats(environment_id)
print(f"workers_polling={stats.workers_polling}")
```

A value of at least 1 confirms that a worker is connected.